**I've just started learning to code, and a friend pointed me to Anthropic's "Guest Lecture Series: Leadership in Engineering." I assumed it was an intro course for new developers. Is that right?**

No, it has a different audience. The Guest Lecture Series: Leadership in Engineering is a webinar series on claude.com, and Anthropic says it is "built for engineering leaders whose roles are changing with AI, from how they plan roadmaps to how they make decisions." The intended attendee is someone who leads engineers and is finding that AI alters parts of that job, including roadmap planning and decision-making. Its stated topics are leading engineering teams, roadmap decisions and career paths in the AI era.